**Objections and replies: disputed classifications on Claude Platform**

Teams sometimes disagree with the label their Claude-based product receives. The label, promptable or non-promptable, follows from what the product's end customers can do.

*"We only resell access. We never write a prompt ourselves."* That description matches a promptable offering. In a model gateway or resold API access, the end customers supply their own prompts and Claude's responses are passed through to them.

*"Our customers build agents, and it's the agents that talk to Claude."* An agent or app builder is promptable too. The customers author the instructions for those agents and receive whatever the agents produce.

*"Our assistant sees nothing except the customer's own company documents."* A narrow subject does not decide the classification. When end customers ask in their own words and get Claude's answers as written, the assistant is promptable, whether it covers one field or only their company's documents. To be non-promptable it must answer solely from sources the developer controls, check every reply against them, and decline everything else.

*"An airline bot takes free-form questions and is non-promptable, so ours should be as well."* The airline example qualifies through limited output. Its answers come only from the airline's flight data, its policies, and the customer's bookings. Each answer is checked against those sources before display, and other requests are declined. A bot missing those controls is a different product.

*"A product with our name appears in the non-promptable examples."* Those examples are typical versions, each classified with the test published under "Promptable and non-promptable offerings." A product that works differently from the typical version is classified by its own end customers' abilities.